**Half the time Claude's answer isn't what I was after, and I don't know what to change. Does Claude Academy have something on asking better?**

Yes, Claude 101 covers this. Among the course's stated outcomes are three prompting abilities: writing clear prompts, refining those prompts when the results miss, and applying the AI Fluency framework to get better outcomes from Claude. The second one matches your problem, since it deals with what to do after an answer falls short. A prompt is the message you send to Claude, and the basics of effective prompting come early in Claude 101, alongside your first conversation. You can take the course with a Claude account on any plan, including Free.